Monitoring and interrupting the chain of thought is a Claude Code practice recommended by Vulcan Technologies CEO Tanner Jones. "Try to scrutinize the chain of thought and watch what it's doing," he suggested. "Have your finger on the trigger to escape and interrupt any bad behavior." Anthropic's November 2025 article on YC startups adds that this is especially important when running multiple instances, because catching a wrong direction within the first few tool calls saves significantly more time than letting Claude Code complete a misguided approach.